Checking a run's status and cancelling a run are handled by `get_run_status` and `cancel_run`, and the schedule is retrieved with `get_schedule`. Readiness runs and AI index coverage runs are fetched through `get_readiness_run` and `get_ai_index_coverage_run`. A content audit has one tool for its status, `get_content_audit_status`, and another for its results, `get_content_audit_results`. Together with `docs_search`, these tools come with OpenLens, the brand visibility plugin in the Claude marketplace.